**Single rendering control for `renderVideo()` (Zoom Video SDK for Web)**

The single rendering control rule in the Zoom plugin's Video SDK Web reference applies to the deprecated `renderVideo()` method: all video streams share one control instead of each participant getting a separate one. The reference gives three reasons. Multiple rendering controls consume excessive resources, performance degrades significantly as participants increase, and a single control handles internal layout management efficiently.

```javascript
// CORRECT: Single video container for all participants
const videoContainer = document.getElementById('video-container');
const stream = client.getMediaStream();

// Render all participants to the same container
await stream.renderVideo(videoContainer, userId, width, height, x, y, quality);
```